To produce book-length world lore, a tabletop RPG publisher splits each volume into many small requests and stitches the replies together in Go. The volumes are generated asynchronously, and the developer would prefer far more room for output in one response.

For requests sent through Claude's Message Batches API, the beta `output-300k-2026-03-24` lifts the cap on `max_tokens`, the per-request output limit, to 300,000. It works on supported models only, and neither Claude Opus 5.6 nor Claude Sonnet 5.6 is supported, so a job on `claude-opus-5-6` doesn't get the higher cap.

With the Claude Go SDK, the batch is created through `client.Beta.Messages.Batches`, and the beta is named in the `Betas` field of `BetaMessageBatchNewParams`:

```go
Betas: []anthropic.AnthropicBeta{"output-300k-2026-03-24"}
```

Each request in that batch uses the `Beta` types too, such as `BetaMessageBatchNewParamsRequestParams` with `BetaMessageParam` messages.